**I want my managed agent's scripts to call Claude themselves. Is a Claude API key safe if it sits in a vault?**

Don't give the agent one. In Claude Managed Agents (beta), neither a Claude API key nor a Claude API access token should go to the agent, vault or not. Sandbox code could call the Claude API directly and do whatever the credential permits, such as starting sessions, deleting them, or running web search and web fetch.

Those calls sit outside the agent's controls: its tool settings, approvals, and budget don't apply to them. In a `limited` environment, one that restricts the sandbox to listed hosts, the calls succeed only if `allowed_hosts` lets the sandbox reach `api.anthropic.com`.